**If I take the Claude button's text from 14 to 21 pixels, which measurements grow?**

All of them except two. On the sign-in and Linked billing buttons for Claude Platform OAuth, every size scales with the button's font size apart from the border and the focus outline. Going from 14 to 21 pixels is a factor of 1.5, so the 40-pixel height becomes 60, the 20-pixel logo becomes 30, the 10-pixel gap becomes 15, and the 8-pixel corner radius becomes 12. Padding grows the same way.

The border remains 1 pixel. The focus outline remains 2 pixels wide and 2 pixels out from the button, with its 2-pixel ring. Claude Platform OAuth is in beta, so it can change and might not suit production use.